**How strictly does the TypeScript SDK hold me to its type definitions?**

*I'm weighing `@anthropic-ai/sdk` against hand-written HTTP calls. My worry is getting boxed in when I need something in the Claude API that isn't documented.*

The types in the Anthropic TypeScript SDK describe the documented API, but the library remains usable beyond them: undocumented endpoints, request parameters and response properties are all reachable. At runtime, the SDK doesn't check that a request matches its declared type. It also doesn't validate extra properties in the API's response, and it doesn't strip them out.

In practice, you call unlisted paths with `client.get` or `client.post`, and you quiet the compiler with `// @ts-expect-error`. One exception deserves attention: extra parameters are silently dropped on `DELETE` requests and on calls with no query or body parameters of their own, such as `client.messages.batches.retrieve()`.